An engineering lead at a small company is asked by her chief executive how many people and how much time a first working demo of an AI document tool has taken elsewhere. One reported example comes from Steno, a small legal support company that built Transcript Genius, a transcript analysis platform driven by Claude 3 Opus. Dan Anderson, Steno's Co-Founder and Chief Technology Officer, said, "We had a proof of concept up within a week." He also noted that Steno was able to build everything needed with one and a half engineers on the project. The one-week figure refers to the proof of concept, an early version showing that the idea works. Both numbers are Anderson's account of Steno's own project, given in Anthropic's case study.